**Sharing the /incident-review skill with teammates in Claude Cowork**

A custom skill such as `/incident-review` in Claude Cowork carries your template, your tone guide and your SLA-credit language, the wording used for service-level agreement credits. The skill can be shared with teammates. Once it is, every incident gets the same customer document, whichever support lead happened to be on shift.